A file can leave the device even though the user has not yet sent a message. That happens in Claude for M365 with a Claude account sign-in: attaching the file is what triggers its upload to Anthropic, using that sign-in, unless code execution is off. The uploaded copy has a 28-day lifetime counted from the upload, or no expiry at all where Anthropic does not accept one for the organization. In neither case does the Claude for M365 add-in perform any deletion of uploaded files.